Two mistakes can keep files in a self-hosted Claude Managed Agents sandbox (beta) from ever reaching a memory store. The first is writing under `/mnt/memory/` but outside a store's directory: file tools reject it, and shell output there is never synced. The second is breaking the link between a directory and its store, after which a directory that still has files is neither synced nor removed at the end of the session. That link is a marker file to leave untouched, named `.anthropic-memory-store`.